**Seeding a store versus checking what a mod saved**

No real store runs in a Claude Code mod test, so the approach depends on what the test checks. To verify what the mod saved, write the two `store` stubs yourself (a stub is a hook answering in Claude Code's place), because the ready-made helper has no return value to examine. When the mod only needs `$.store` to begin with known entries, such as a `count` of `7`, the helper from `claude-code/testing` is enough: `mock.store(on, { count: 7 })`.